**Questions and Answers: What Spotify's Niklas Gustavsson Says AI Agents Made Faster**

These answers draw on Niklas Gustavsson, Chief Architect and VP of Engineering at Spotify, speaking with Claude Code creator Boris Cherny in Anthropic's Office Hours interview series.

**How has his own engineering changed?**
Gustavsson said he is more productive with AI coding agents and can solve problems he really could not solve before. Code bases that would have taken him days or weeks to get into are now places he can enter and contribute to.

**How long does a prototype take at Spotify?**
By his account, an hour or two is enough for a working prototype that can be shared and that shows the idea with real users and real data. Previously the person with the idea had to persuade a group of engineers to build it. Engineers who were not very familiar with building in Spotify's mobile apps benefited too. He said this was unimaginable a year before the interview and had become something Spotify did every day.

**Is this limited to technical staff?**
No. Gustavsson said everyone builds prototypes, including Spotify's co-CEOs, whose prototypes were in the company's internal prototype app store, a place where employees share such work. Several senior executives had produced good prototypes of ideas that their engineering teams, busy with other priorities, had not built. Testing an idea this way takes a day rather than weeks or months, he said.

**What does he recommend to experienced engineers?**
His advice was to focus on the kinds of problems they are able to solve, to give the tools a try, and to find a way of using them that they like. He was careful to say that the change is personal and will look different from one person to the next.